Sofia builds internal tools and wants her own JavaScript to run inside Claude Code whenever Claude uses a tool. She isn't sure what to put on disk.

She needs a mod, a Claude Code plugin whose code registers event handlers called hooks. Claude Code runs a hook when its event occurs, for instance when Claude calls a tool or the spinner is drawn. A small mod consists of three files:

```text
first-mod/
├── .claude-plugin/
│   └── plugin.json
└── hooks/
    ├── hooks.json
    └── register.js
```

`plugin.json` is the plugin's manifest. `hooks.json` points to her code file. `register.js` holds the code itself and is called the hooks module; it tells Claude Code which events to run her functions on. These hooks differ from settings hooks, which are shell commands, HTTP requests, or prompts configured in a settings file.